**Another 90 days for a manually provisioned tunnel**

Extending TLS validity is a hands-on task when the Anthropic Helm chart for MCP tunnels runs with `setup.enabled: false`, because that mode has no renewal CronJob. Working in the saved `mcp-tunnel/` directory, create a signing request from the current key and sign it with the original CA, never a newly generated one. The proxy hot-reloads the result once it is applied to the `mcp-tunnel-cert` Secret. MCP tunnels on Claude Platform are a research preview.

```bash
export TUNNEL_DOMAIN=YOUR_TUNNEL_DOMAIN_HERE
openssl req -new -key data/tls.key -out /tmp/server.csr -subj "/CN=${TUNNEL_DOMAIN}"
openssl x509 -req -in /tmp/server.csr -CA data/ca.crt -CAkey data/ca.key \
  -CAcreateserial -out data/tls.crt -days 90 -extfile data/tls.ext
kubectl -n mcp-tunnel create secret generic mcp-tunnel-cert \
  --from-file=tls.crt=data/tls.crt --from-file=tls.key=data/tls.key \
  --dry-run=client -o yaml | kubectl apply -f -
```